`claude-opus-4-8` is an example of a plaintext advisor in Claude Managed Agents (beta), meaning its advice to the session's primary thread can be read by the client rather than arriving redacted. The pairing comes with a condition on the agent's own model: a plaintext advisor such as this one is valid only when the agent itself runs on `claude-opus-4-8` or a model below it.